**Exact HCL to release a Claude Tag channel from Terraform?**

The resource is declared as `resource "anthropic_beta_claude_tag_slack_channel" "incidents"`. I want it unmanaged and not deleted. What goes in `from`?

**Answer:** `from` takes the address of the resource block you are replacing, which is the resource type and its name joined by a dot. For your Slack channel, write this in place of the old block:

```hcl
removed {
  from = anthropic_beta_claude_tag_slack_channel.incidents

  lifecycle {
    destroy = false
  }
}
```

The `destroy = false` line belongs inside the nested `lifecycle` block, and it is what keeps the channel in Claude Tag. Run `terraform apply` to finish. The resource comes from Anthropic's Terraform provider and calls the Claude Tag API, a beta limited to Claude Enterprise organizations.